**Q: My client has their own IPS. My understanding is that pulling a model from BlackRock Advisor Center in the Claude for Financial Advisors portfolio review won't turn that model into the target that drift is measured against. Do I have that right?**

Yes. Under the plugin's `portfolio-rebalance-review` skill, a model from the model-research platform is not automatically the drift target. When the household has its own IPS (investment policy statement), models feed only Step 3, the model-portfolio mapping. A second rule covers the other case: when Step 2 sourced the drift target from an assigned or advisor-selected model, Step 3 scores the holdings against that same model and never a different one.